A UX designer read the original pitch for an edit-review add-on to Claude Code and expected a panel to pop up whenever Claude finished working. She installed it, asked for a change, and saw only one extra line of text. She wonders whether something is broken.

Nothing is broken. The original idea for Replay Theater, a mod in the anthropics/claude-code-playground repository, had the pane open by itself after each turn. The built mod behaves differently: it shows a one-line hint above the prompt, and it opens the pane only on request.

```text
▶ Replay: 5 edits (press r)  [ Replay ]
```

To see the pane and step through the diffs, she types `/replay` or presses the Replay button in that hint.